**Token counting and Message Batches reject `thread`**

Token counting on the Claude API returns a 400 error for a request that includes `thread`, the parameter for message threads (beta). Count the full conversation instead, and include `system` and `tools` in that request. Message Batches also lacks support for threads, but the failure surfaces in a different place: the request item that includes `thread` ends with an `invalid_request_error` in the batch results.